# Four mistaken assumptions about a freshly saved EFS workspace

Enterprise Frontier Safeguards (EFS) is in beta on Claude Models on Google Cloud (Anthropic managed). An EFS workspace uses a bucket that you own, selected under two settings: **Sealed Safety Data storage** and **Safety Case and Transcript storage**. The assumptions below lead teams to send real traffic too early.

**"The save succeeded, so the data is going to our bucket."** There is a gap between saving and the bucket selection taking effect. In that gap, Anthropic-managed storage might receive the Sealed Safety Data. The workspace should get only test requests without sensitive data until the gap closes.

**"We have Legacy ZDR, so the gap doesn't concern us."** A Legacy Zero Data Retention (ZDR) arrangement makes no difference here. Organizations with that arrangement face the same possibility of Anthropic-managed storage and have to start with the same non-sensitive test requests.

**"Objects are arriving, so everything is arriving."** What shows up in the bucket after test requests is Sealed Safety Data. Those objects say nothing about whether Transcripts or Safety Cases reach the bucket. A separate check in the Claude Console covers that setting: select the workspace on the Workspaces page and confirm that **Cases, transcripts** under **Data retention** shows your bucket.

**"Any new object proves that the new workspace is set up."** That reading fails if a different workspace already sends data to the bucket. New objects then don't demonstrate that your change took effect, and the next step is to ask your Anthropic account team before any real traffic goes to the workspace.

For a bucket that no other workspace writes to, keep to test requests until 10 minutes after the first new object arrives under `safeguards-data/slab/` in your organization's folder.